**Type A and Type B Assumptions Compared**

In Phase 2 of the Risk Assessment and Assumption Analysis skill in Anthropic's Bio-Research plugin, Claude is told to work with a scientist to list every assumption a project makes, from its inception to its conclusion. Each one belongs to one of two categories.

| | Type A | Type B |
|---|---|---|
| Subject | Biological reality | Technical capability |
| Nature | Facts about the world that either are or aren't true | Whether technology can do what is needed |
| Changes during the project? | No | It can, as methods improve |

Typical Type A assumptions are that new cell types exist beyond those currently known, that a particular gene regulates the process under study, that two proteins physically interact, that a pathway functions in the organism of interest, and that the biological effect size is detectable.

Type B examples concern tools and methods: a specific cell type can be isolated, sequencing will generate high-quality data, an assay has sufficient throughput, computational analysis can distinguish signal from noise, and gene editing will work in the system.

The split carries into Phase 3, where each assumption is scored for risk. Two of the skill's four critical scoring rules depend on it. One says to distinguish biological from technical assumptions, and another says to consider whether the technical ones might improve over time. The remaining two rules apply to both types. Scorers should be brutally honest, trying to convince themselves that they are wrong instead of right, and they should note which assumptions depend on earlier ones succeeding.